Look at `inference.list_models`, together with the list permissions, when a self-hosted Claude Managed Agents server on the `bedrock` provider can't read Amazon Bedrock's model list. The server relies on that list to find models newer than its own release. Without it, saving an agent that uses such a model fails with `model is not supported`. If you change the setting, restart your servers.